In the Claude Console, Workload Identity Federation is where an organization registers its identity provider. For Claude Platform OAuth (beta), the identity provider is the service in your infrastructure that signs short-lived JWTs for your back end and publishes its public keys as a JSON Web Key Set. The result of registering it is that Anthropic accepts JWTs signed with your keys.